Switching away from an admin profile in the `ant` CLI for Claude Platform does not erase anything: the credential for that profile remains stored on disk. An administrator who has no plan to reuse it in a later session can both delete it and revoke its tokens server-side with one command. For a profile named `admin`, that command is `ant auth logout --profile admin`.